**The `/clear` command in the Claude Agent SDK**

`/clear` is a command that you send as a prompt in a Claude Agent SDK session to reset the conversation to an empty context. Prompts that come after it start with no prior conversation history. The earlier conversation is not erased, because it remains on disk. To go back to it, pass its session ID to the `resume` option.